**Q: Can a single Managed Agents session see several repos at once? Is there one token field for all of them?**

A Claude Managed Agents session can mount multiple GitHub repositories, and the token is set per repository. In Go, add one `OfGitHubRepository` entry for each, with its own `URL`, `MountPath` and `AuthorizationToken`:

```go
resources := []anthropic.BetaSessionNewParamsResourceUnion{
    {
        OfGitHubRepository: &anthropic.BetaManagedAgentsGitHubRepositoryResourceParams{
            URL:                "https://github.com/org/frontend",
            MountPath:          anthropic.String("/workspace/frontend"),
            AuthorizationToken: "ghp_your_github_token",
        },
    },
    {
        OfGitHubRepository: &anthropic.BetaManagedAgentsGitHubRepositoryResourceParams{
            URL:                "https://github.com/org/backend",
            MountPath:          anthropic.String("/workspace/backend"),
            AuthorizationToken: "ghp_your_github_token",
        },
    },
}
```

Pass the slice as `Resources` in `anthropic.BetaSessionNewParams` when calling `client.Beta.Sessions.New`. Here the repositories are mounted at `/workspace/frontend` and `/workspace/backend`, and the same token string is repeated in each entry.